A small deal team advising on an acquisition faces a mountain of transaction paperwork and a signing date that isn't moving. The senior lawyer leading it wants her people to spend their hours on the documents that carry real questions.

Due diligence is one of four uses that Legora names on its Claude Marketplace listing. Legora is a legal work platform powered by Claude, and it says its due diligence capability lets users "review transaction documents at volume and flag what needs a closer look." For the deal team, the relevant words are "at volume" and "flag." Legora's claim is that the platform works through large numbers of documents and marks the ones deserving more attention, which gives the lawyers a place to direct their own close reading.